**When an `inference_geo` pin is validated**

An `inference_geo` pin, which fixes the geography of a Claude Managed Agents agent's model requests, is validated at three points: when the agent is saved, when a session is created, and on every turn. If the workspace's `allowed_inference_geos` list is narrowed so that the pinned value is no longer allowed, new sessions from that agent are blocked. A session already running is not grandfathered; its next turn is refused. This strictness is what makes the pin usable as a residency control.